**Q: Where should cache breakpoints go in a long-running Claude computer use loop?**

Anthropic's May 2026 guide to computer and browser use with Claude recommends splitting the API's four breakpoints in two groups. One goes on the system prompt or the trailing tool definitions, since that prefix rarely changes within a session. Up to three more go on the most recent tool results, because recent history carries the highest invalidation risk and the savings there compound over long sessions. Those recent breakpoints move forward every turn. Clear the previous iteration's breakpoints as you advance them, or you will overrun the four-breakpoint limit.